A Go team that already has tools on an MCP server should not rewrite their schemas or reshape their results to use them with Claude. The SDK performs that conversion for its beta tool runner, through the `mcp` package, installed first with `go get github.com/anthropics/anthropic-sdk-go/v2/mcp`. If the server is remote and the Claude API can reach it, look at the MCP Connector instead.